**Launch day or later, public models only**

No launch demo is posted ahead of the launch it belongs to, and none refers to a model that is not publicly available. Launch day is the earliest point at which an entry is added, and it may be added later than that. These limits govern the demos from model launches that the Anthropic DevRel team publishes, with exact prompts and setups, in `launch-demos/` within the anthropics/claude-code-playground repository on GitHub.